**Troubleshooting `setup init` for MCP tunnels: credentials, tunnel reuse and token rotation**

These entries cover `setup init`, the provisioning subcommand of the setup component for MCP tunnels on Claude Platform, currently a research preview.

**Authentication isn't working.** The command signs in through Workload Identity Federation (WIF), so check the variables it reads. `ANTHROPIC_FEDERATION_RULE_ID` and `ANTHROPIC_ORGANIZATION_ID` should be present, and `ANTHROPIC_WORKSPACE_ID` is optional. For the identity token, set `ANTHROPIC_IDENTITY_TOKEN_FILE` or `ANTHROPIC_IDENTITY_TOKEN`, exactly one of the two. If both are set, remove one.

**I suspect a missing service account ID.** An unset `ANTHROPIC_SERVICE_ACCOUNT_ID` is not the cause. The setup component works out the service account from the federation rule and does not need that variable.

**A new tunnel appeared when I wanted my existing one.** Without `--tunnel-id` or `TUNNEL_ID`, the command creates a tunnel unless the output already holds a tunnel ID. Supply the `tnl_...` ID to attach to a specific tunnel.

**I re-ran without an ID and got the same tunnel back.** This is expected behavior. An ID stored in the output by an earlier run is reused.

**The tunnel token did not rotate on re-run.** Look at `--token-version`. It is a change-detection string, and rotation is triggered when its value is new. The Helm chart and the Compose example both begin with `1`, so passing `1` again signals no change. Use a different value, for example `2`. The flag has no default value.